# Worked Example: A New Proxy Address for Claude Desktop on Windows

An administrator supports Windows developers who run local Claude Code sessions in Claude Desktop's Code tab. Those sessions should use `http://proxy.example.com:8080`. The company's proxy auto-config (PAC) file sends `git.example.com` direct, and the computers have no Claude Code managed settings yet.

**Choosing the variable set.** Deploying `NO_PROXY` alone would only exempt certain hosts from the proxy that Desktop already passes to sessions. A different address calls for all three variables: `HTTPS_PROXY`, `HTTP_PROXY` and `NO_PROXY`.

**Building the bypass list.** Every host that has to avoid the proxy must be named, so `git.example.com`, which the PAC file routes direct, goes in. Because a proxy address is being deployed, the administrator also keeps `localhost`, `127.0.0.1`, `::1` and `.local`. Those entries let local requests, like one to an MCP server at `http://localhost`, bypass the proxy.

**Writing the managed settings.**

```json
{
  "env": {
    "HTTPS_PROXY": "http://proxy.example.com:8080",
    "HTTP_PROXY": "http://proxy.example.com:8080",
    "NO_PROXY": "localhost,127.0.0.1,::1,.local,git.example.com"
  }
}
```

**Accounting for side effects.** Two warnings apply to this fleet. These are the first Claude Code managed settings on the machines, so the administrator also sets the `parentSettingsBehavior` key to `"merge"`, which lets the policy that Desktop passes to sessions continue to apply. The deployment also creates a managed settings file on Windows, which costs developers their WSL sessions until the administrator allows them.